**Q: My coding-agent eval on the Claude API runs in a sandbox that also contains the expected answers. The system prompt says not to open that folder. Good enough?**

No. Writing "don't look" in a prompt is not a defence. Ground truth, meaning the correct answers your grader compares against, has to be structurally out of reach of the model under test, so that it cannot get to them even if it tries.

Check each route. The answers should not sit in a file in the sandbox, in a checked-out repo, or in leftover commit history. They should not appear in a grader prompt the model can see. If the model has search, they should not be on the open web either. In your case, move that folder out of the sandbox before you trust any scores.